**Why each conformance store must start empty**

The tests that validate a Python `SessionStore` adapter for the Claude Agent SDK use the same session keys from one contract to the next. For that reason, every store built for them needs blank, isolated backing storage, for example a new test database, a unique key prefix, or a fresh in-memory fake. When the adapter's constructor expects a pre-configured client, wrap the construction in a lambda that sets up this storage on each call. Only a no-argument constructor lets you hand the bare class to `run_session_store_conformance`:

```python
from claude_agent_sdk.testing import run_session_store_conformance

# MyRedisStore is your adapter; this form needs a no-argument constructor
await run_session_store_conformance(MyRedisStore)
```